A solo developer building a tabletop game assistant sends the whole rulebook to Claude with every request. She wants to stop paying full price for the repeated text, but she does not want to work out by hand which part of the prompt to mark for reuse.

Automatic caching is the simplest form of prompt caching, the Claude API feature that makes repeated context cheaper on subsequent requests. In the TypeScript SDK she passes `cache_control: { type: "ephemeral" }` at the top level of `client.messages.create`, beside `model` and `messages`. The API then caches the last cacheable block, so she does not pick a block herself.

```typescript
const response = await client.messages.create({
  model: "claude-opus-5-6",
  max_tokens: 16000,
  cache_control: { type: "ephemeral" }, // top-level parameter
  system: rulebookText,
  messages: [{ role: "user", content: "Summarize the combat rules" }],
});
```